**Q: Could you walk me through what happens, step by step, when I ask the head of research to compare a few tickers like NVDA, AMD and MU?**

In Act 5 of the research-desk workshop, a Claude Managed Agents exercise in Anthropic's cwc-workshops repository, the head agent first reads the desk memory. It then calls its custom tool, `dispatch_analysts`, and its session goes idle at `requires_action`. Your server fans out one analyst session per ticker, the validated scorecards go back as the tool result, and the head writes the ranked report in the same conversation. A follow-up answerable from memory alone triggers no dispatch. You can close the tab and reopen it, and the conversation is still there, since it never lived in the browser.